**Glossary: four terms for scripting the `ant` CLI**

The `ant` CLI operates on Claude API resources, including those of Claude Managed Agents, and is designed to compose with standard shell tooling. These terms describe what its output looks like in different situations.

**Bare ID.** An identifier printed alone on its line, with no quotes or surrounding JSON. Adding `--transform id --raw-output` to a list endpoint produces one per line, which is input that `head` and `xargs` accept as it stands:

```bash
ant beta:agents list --transform id --raw-output | head -1
```

**Error transform.** A filter applied to the response when the API returns an error. The flag is `--transform-error`, and its companion `--format-error` controls the format. They mirror `--transform` and `--format`, but they act on error responses. An expression such as `error.message` keeps one field. When the expression matches nothing, the CLI falls back to printing the full response body.

**Event stream.** The live view of a Claude Managed Agents session. The command below writes each event to stdout at the moment it arrives, so it suits watching a session that is still running:

```bash
ant beta:sessions:events stream \
  --session-id session_01JZCh78XvmxJjiXVy3oSi7K \
  --format jsonl
```

**Interactive explorer.** The view that list commands open by default when they run in a terminal. Someone who wants the results printed, for example session messages from `ant beta:sessions:events list`, overrides it by passing `--format auto`.